**Red and green lines with numbers in a Claude Code mod's diff**

Red shading marks a removed line and green shading marks an added one when a Claude Code mod draws a diff. The hunk's `@@` line does not appear, because Claude Code shows line numbers in its place. If an old line closely resembles its replacement, the differing words are shaded more strongly than the rest. This rendering comes from the `Code` element with `format: 'diff'`, whose `source` prop holds unified diff hunks. None of the numbering or shading applies in the VS Code extension, where `Code` displays `source` as plain text.